**Q: Claude won't fetch any web page in our Chat conversations in Claude Desktop on third-party (3P). We never restricted anything. Is the sandbox blocking it?**

A: The sandbox isn't involved. Web fetch in Chat runs in the app on the device, never inside a sandbox. The likely cause is that you have no allowlist: every fetch is checked against `allowedEgressHosts`, and when no allowlist is configured, fetch is disabled. Leaving the setting empty of configuration turns fetching off rather than opening it up, so configure `allowedEgressHosts` to allow the hosts Claude should reach.

One exception applies. If you route Web Fetch through your own MCP server, that server does the fetching instead of the app, and the `allowedEgressHosts` allowlist doesn't apply to those fetches.